A game writer's tool lets her edit earlier turns of a story conversation with Claude. After she rewrites an opening scene, the next request comes back with a 400 error, although her code has not changed.

Her request sends Claude's earlier thinking blocks back in `messages`, and the Claude beta Messages API runs a conversation check on them. A block fails that check if it was created in a different conversation, or if the messages before it have changed since. Her edit triggered the second case.

`BetaThinkingPrefixMismatchBehavior` sets what follows. Its default, `"error"`, fails the request with a 400 error, which is what she saw. The other value, `"drop_block"`, removes the failing blocks and lets the request proceed. That choice has a cost: the model no longer sees the reasoning that was dropped.